The Brightcove MCP server, which connects Claude to a Brightcove account, exposes roughly 460 tools across the Brightcove platform. Its Claude marketplace listing divides them by effect. Read-only tools run immediately. Tools that change or delete data are marked as destructive, and for that reason the assistant asks for confirmation before it runs them, according to the listing.